Suppose a Claude API application retrieves pages with a web tool dated `_20260209` or later and also wants Claude to analyze data, process files or build visualizations in the sandboxed container. It has to declare code execution for that work, and the version matters, because pairing those web tools with an older one is rejected by the API. The version to declare is `code_execution_20260120` or later.

```json
{
  "tools": [
    { "type": "web_fetch_20260318", "name": "web_fetch" },
    { "type": "code_execution_20260120", "name": "code_execution" }
  ]
}
```